The three data types in a customer's own Enterprise Frontier Safeguards (EFS) bucket are Sealed Safety Data, Transcripts and Safety Cases. Sealed Safety Data stores, in encrypted form, the prompts and instructions that the platform (the business serving that customer with Claude) includes in the customer's traffic, and the customer's team can't read it. Transcripts are readable copies of prompts and responses. The team can read both Transcripts and Safety Cases, and these show part of the platform's prompt and instruction text.